# Questions and answers: Claude Code's helper subagents

Besides Explore, Plan and general-purpose, Claude Code includes helper subagents for narrow jobs. A subagent is an assistant to which Claude delegates a specific type of task.

**What handles `/statusline`?**
Running `/statusline` to configure your status line brings in statusline-setup, which runs on Sonnet.

**What answers a question about a Claude Code feature?**
That is claude-code-guide, and its model is Haiku.

**My cloud provider account doesn't offer the default Haiku. What does claude-code-guide use?**
If the default Haiku is unavailable in your cloud provider account or LLM gateway, and you have not pinned one, the agent can switch. It can use the value of the `CLAUDE_CODE_SUBAGENT_MODEL` variable, or else the model of your conversation.

**Does web-fetch read every web page?**
Claude uses web-fetch to read a page only in sessions that use this subagent. It runs on Haiku, and when it can't use Haiku it takes the model of the conversation that starts it.

**Are helper requests outside my usage limits?**
No. Every subagent sends its own requests, and they count toward the same usage limits as the main conversation.

**Do helpers share my context window or escape my permissions?**
Neither happens. Each subagent has a context window of its own, a custom system prompt and specific tool access, and your permission rules apply to it.

**Can a subagent carry work across several sessions?**
No. Subagents operate inside a single session. For work across several sessions, look to running agents in parallel instead.